**My cleanup job reads a memory, decides it's stale, then deletes it. What if the agent rewrites the file between my read and my delete?**

Make the delete conditional. In Claude Managed Agents memory stores (public beta), `memories.delete` takes an optional `expected_content_sha256` argument, which ties the deletion to the hash of the memory's content. Supply the hash you saw when you read the memory, as in this Python SDK example:

```python
mem = client.beta.memory_stores.memories.retrieve(memory_id, memory_store_id=store.id)

client.beta.memory_stores.memories.delete(
    mem.id,
    memory_store_id=store.id,
    expected_content_sha256=mem.content_sha256,
)
```

Updates spell their guard differently: `memories.update` uses a `precondition` object of type `content_sha256`, while the argument for a delete is `expected_content_sha256`.